**Virtual background and tab audio in the Zoom Meeting SDK for Web**

Virtual background in the Zoom Meeting SDK for Web works on Chrome, Firefox and Edge, and it is unsupported on Safari, iOS/iPadOS and Android. Share Tab Audio has narrower coverage: only Chrome and Edge support it, and on both it requires SharedArrayBuffer, which means the site must enable COOP/COEP headers. The browser support reference in the Zoom plugin, a partner-built Claude plugin in anthropics/knowledge-work-plugins, records both features this way.